Marek's hotel-booking service needs a logged-in guest's token for every call, and a room must be held before it is confirmed. He wants an assistant that neither handles the token nor skips a step.

The backend design of Claude Commerce Agents (anthropics/commerce-agents) addresses both. Each backend method calls the business's service server-side, using the credential that the host holds for the session, and the model reads only the result. A flow whose steps have a fixed order enforces that order in the backend, so the hold-then-confirm rule belongs in Marek's backend code.

For the details he reads `docs/backends.md`, the backend guide. It walks through identity and credentials, ordered flows, checkout, products with options, and figures that a platform cannot supply.